When the Code tab's environment menu in Claude Desktop shows Local greyed out with "Disabled by your organization", sessions that run on the device itself have been turned off and only remote environments such as SSH remain. The 3P (third-party deployment) notes for v1.37937.0 announced the control on 2026-08-25. It is placed in Claude Code's `managed-settings.json` and is named `disableDesktopLocalSessions`.